**Decision guide: does the MCP Events Extension cover it, or do you build it?**

SEP-3415 (MCP Events Extension, created 2026-10-05, Final) lets a client subscribe to a server's event type with `(name, arguments)`. Several common needs fall outside this revision. The current MCP specification is authoritative for anything changed since.

| You need | What SEP-3415 offers | What to do |
| - | - | - |
| Events from before you subscribed | No mechanism. A cursor, the opaque marker used to resume, represents "now" and forward. | Do not expect a new subscription to backfill history. |
| Guaranteed delivery | Out of scope. | Do not assume every event arrives. |
| Delivery through SQS, MQTT, Kafka or Pub/Sub | No queue bindings. | Run an MCP proxy that receives events by poll, push or webhook and writes to your queue, then read with the queue's native client. |
| Filters written in CEL or JSONPath | No predicate language. Arguments are simple key-value pairs. | Read the event type's `inputSchema`, where the server defines its own argument semantics. |
| Server A's event firing server B's tool | No cross-server routing. | Handle it in the application or orchestration layer. |
| A prompt template instantiated when an event fires | Event-bound prompts are deferred to a future version. | Leave it to the client application. |
| A schema version to pin | No `schemaVersion` field and no version negotiation at subscribe time. | Expect additive changes, and expect the server to terminate the subscription on removal or a breaking change. |

For exact drift detection, the SEP names an in-band fingerprint as a possible additive follow-on: a `payloadSchema` hash carried in `_meta` on the descriptor and echoed on each `EventOccurrence`. It is not part of this revision.